Before deep debugging of a Zoom integration, or before troubleshooting one that combines several Zoom products, the Zoom plugin for Claude offers a short set of checks to run first. Following them is a recommended operational convention, since the skill does not require the file and is entered through `SKILL.md`. The checks are kept at `skills/general/RUNBOOK.md` inside the plugin's directory, in the partner-built folder of the anthropics/knowledge-work-plugins repository on GitHub, under the title "General Skill 5-Minute Preflight Runbook".